Omar's team at a bike shop has finished interviewing a service manager. The candidate scored adequately on everything, and now the room is quiet because nobody knows which question should decide it. The job-post-builder skill in Anthropic's small-business plugin includes a debrief guide, its instructions for the discussion after interviews, with a decision framework for this moment. It frames the hiring decision as "Would we be excited to have this person on the team?" and not just "Did they clear the bar?" Clearing the bar still counts, and the skill's rubric labels a score of 3 "Meets bar," but the framework asks for more than that. Omar would put the excitement question to his interviewers after they have shared scores and discussed the competencies where those scores diverged.